Newly added to the compensation committee's closed channel, Adaeze is about to ask Claude for help with a salary band review. She does not know what earlier members set up there, and she would rather not guess what Claude can reach before handing it a sensitive job.

With Claude Tag, a member of a private channel can simply ask first:

```
@Claude what can you access from this channel?
```

The question fits between two other steps. Beforehand, Claude is added with `/invite @Claude` if it is not yet a member, and afterward the task is run. The check is worthwhile because tools can be connected to one private channel alone, and whatever Claude's account can read in them is available to every member through Claude. Adaeze reads the answer, then starts the review.